**Two `invalid_grant` cases that keep the connection**

`invalid_grant` does not always cut off a customer in Linked billing, a feature of Claude Platform OAuth (beta). A connection is the record that ties the customer's Claude organization to one of your user profiles. It survives when a replaced refresh token reaches `auth.claude.com` again within 30 seconds and one of these holds:

- The token has already been resent once.
- It is the first resend, but the token was under 30 seconds old when it was replaced.

Both requests are rejected with `invalid_grant`, and the connection stays.